**Writing the question on the picture itself**

A question for Claude does not have to be typed as separate text, because it can be written directly on the image. One demonstration used a circle diagram carrying a written question, in a user message that contained nothing but the image. Claude applied πr^2 to the stated radius of 12 and replied with 144π square units. The Claude Cookbook notebook "Best practices for using vision with Claude," published May 8, 2024 with `claude-opus-5-5` as the model in its code, calls this technique visual prompting.